A coding bootcamp instructor plans a lesson on packaging customizations for a coding assistant, and she wants working samples made by the vendor to show her class. Anthropic developed a few example plugins for Claude Code and mentioned them in its October 9, 2025 announcement. They cover PR (pull request) reviews, security guidance, and Claude Agent SDK development. There is also a meta-plugin, a plugin whose job is creating new plugins. A plugin here means a package of any combination of slash commands, subagents, MCP servers, and hooks. Her students can look at the PR review example to see a finished plugin, and turn to the meta-plugin when the lesson moves on to creating their own.